The messages endpoint of the Claude Compliance API leaves thinking blocks, tool definitions, and MCP server configuration out of local session transcripts, so Claude Enterprise organizations can't get them there for sessions on users' machines. Instruction content is treated differently. A project instruction file such as `CLAUDE.md` shows up as ordinary user-role content. Skill content is present when the client sends it as message content, and nothing sets it apart from other user text.